"Send to Claude" is a checkbox on comments in Claude Design that passes a comment to Claude as a change request. To change one element, the user turns on comments, clicks the element, writes what they want and keeps "Send to Claude" checked. Claude then makes the change and posts a reply in the comment thread.